A scheduled deployment is a resource in Claude Managed Agents (beta) that runs an agent on a recurring cron schedule. Every time the schedule fires, the platform creates a session. Deployment IDs start with the prefix `depl_`, and the endpoints live under `/v1/deployments`. Requests to them carry the header `anthropic-beta: managed-agents-2026-04-01`.